A `system.message` that gets rejected while a Claude Managed Agents session waits on a custom tool result or tool confirmation may simply be packaged wrongly. Without async tools, neither a lone `system.message` nor one paired with a `user.message` goes through while tool events are pending. Either place it after a tool result event within one request, or resolve the pending tool events first. The state that triggers this rule is an idle session with `stop_reason: requires_action`.